A quarterly adoption count for a biotech company's leadership deck came out lower than expected. The developer's loop over the organization's Claude events ended with `if len(data) < 100: break`, on the theory that a short batch is the final batch.

With the Compliance API Activity Feed (`GET /v1/compliance/activities`), that theory is wrong. A page may contain fewer than `limit` activities while `has_more` is still `true`, so the only signal to stop is `has_more` being `false`. The loop should test that field.

The `limit` parameter is a cap on each response. It defaults to 100 and goes up to 5,000, so the count can use larger pages and fewer calls. Activities come newest first, and when two share the same `created_at`, the activity ID decides their order.